Locating the plant's profile and any rate comes before the other inputs to a machine diagnosis. The profile is read from `profile_path` and any rate from `rates_path`, after the `setup_page_first` step of a lookup script has been done. The command for that script is:

```
python3 -I <this skill's folder>/../../shared/scripts/plant_setup.py find
```

These instructions come from `breakdown-diagnosis`, a skill in Anthropic's Claude for Manufacturing plugin, which has Claude run the command from the task's own folder and forbids a `cd` into the plugin.